Handling of `ca.pem` precedes the allowlist edit when your own certificate authority signed a Model Context Protocol (MCP) host's certificate. In self-hosted Claude Managed Agents, save the authority's certificate under that name and give it to the server, and only afterward allow the host and apply that change. An install with trust already configured takes the certificate in its existing location. On Kubernetes, that is the `ca.pem` of the ConfigMap named by `server.trustedCA.configMapName`. On Docker Compose, it is the file named by `SSL_CERT_FILE` in `.env`.